The `expires_at` field of a Claude Files API file behaves differently depending on the request's headers. Through `client.files` with no beta header (Anthropic Python SDK 0.124.0 or later), a file that has no expiry shows `expires_at` as `None`. Requests that send the older `files-api-2025-04-14` header get the field back only when an expiry is set.

```python
uploaded = client.files.upload(file=Path("report.pdf"))
print(uploaded.expires_at)  # None
```